"Open the procurement system, find every PO from our top ten suppliers in Q3, and pull the line items into a spreadsheet." A request like this one, about purchase orders (POs) in a login-protected web app, is something Claude can carry out once the user has signed in through their browser. It works for any tool with a browser interface, homegrown ones included. Claude in Chrome is the product that makes such web apps scriptable through ordinary instructions.